**Troubleshooting: my evaluation score changed, and I can't tell whether the change is real**

These symptoms come up when tuning an agent on the Claude API. The reference numbers are from Anthropic's tau2-bench retail measurements, including two searches by the Claude API skill's `hillclimb` command, which tests configuration changes automatically.

**Symptom: a prompt edit looked good, then the gain disappeared.**
Two runs may be too few. On Claude Sonnet 5 at `low` effort, an edit that looked up orders after login rather than asking for an order ID reached 79.8% on two runs and 74.3% on three fresh ones. In the second search, which started from Claude Sonnet 5 at default effort, an accuracy edit went from 79.8% to 73.7% the same way. Identical runs of a starting configuration differed by as many as 5 tasks in 57. Measure that spread before trusting a gain.

**Symptom: the pass rate dipped after turning on prompt caching.**
Compare the dip with run-to-run noise. Claude Sonnet 5 at default effort passed 79.2% uncached and 76.0% cached, a difference under 4 tasks. Cached runs with nothing changed scored anywhere from 85 to 93 of 114, so the accuracy effect could not be measured at that sample size.

**Symptom: the targeted cases pass, yet the total fell.**
Look for regressions elsewhere. An edit telling Claude Sonnet 5 at `low` to transfer to a human only on request fixed 3 cases and broke 10 with a generic "say what you can and can't do" template. The score was 71.9%, and the search reverted it.

**Prevention.** Anthropic split the 114 tasks into 57 for searching and 57 held out from the search. Kept steps were judged on two runs, while starting points and the confirmed configuration used the mean of three held-out runs.